**Q: Can Granted show who got funded before?**

For federal awards, its listing says that it can. The Granted plugin for Claude, according to its page in the Claude marketplace, lets users analyze 7 million federal award records "to see who's actually winning." That number counts award records, and the records are described as federal. It is separate from the other figure on the page, the 133,000 US foundations that users can research. The plugin's tool list includes one named `get_past_winners`. The 7 million figure and the stated purpose both come from Granted's own listing.